**Q: I've always assumed the `sonnet` alias in Claude Code means the same model on every cloud. We use both Bedrock and Foundry. Is that right?**

It isn't, because the alias depends on the platform. Claude Code 2.1.332 (November 25, 2026) changed the `sonnet` model alias, the short name that stands in for a specific model, to Sonnet 5.5 on Google Cloud's Agent Platform and on Microsoft Foundry. On Amazon Bedrock, `sonnet` stayed at Sonnet 4.5 in that release. With 2.1.332, your Foundry sessions therefore resolve `sonnet` to Sonnet 5.5 and your Bedrock sessions resolve it to Sonnet 4.5. The same release moved Foundry's `opus` alias to Opus 5.5.